**Narrowing and starting Linear projects**

To narrow a list of Linear projects by lead, members, status, health, accessible teams or dates, pass a `ProjectFilter` to `projects(filter, first)`; the named filter fields are `lead`, `members`, `status`, `health` and `accessibleTeams`. Starting a project takes an input with a name, team IDs, description, status ID, lead ID, member IDs, start date and target date, sent to `projectCreate`. Later edits use `projectUpdate(id, input)`. Anthropic's claude-tag-plugins repository covers these calls to Linear's GraphQL API in its linear-api skill.

```graphql
projectCreate(input: {name, teamIds, description, statusId, leadId, memberIds, startDate, targetDate})
```